Connected systems and data sources should be set up early in a Claude Cowork rollout, according to Anthropic's guide "Deploying Claude across your organization." The guide says Anthropic's pre-built plugins are much more useful when they work with real data and have organizational context. Its example is a sales plugin that reads a company's most critical Salesforce dashboard, which it calls "categorically more useful" than one that doesn't. Connections are also what make adoption Level 1 possible, since users without them stay stuck at Level 0, which is chat.